# Welcome note to a new teammate on our Claude integration

Our service talks to the Claude Messages API through the Python SDK, and the smallest version of what it does looks like this:

```python
client = anthropic.Anthropic()

response = client.messages.create(
    model="claude-opus-5-6",
    max_tokens=1024,
    messages=[{"role": "user", "content": "Hello!"}],
)
if response.stop_reason == "end_turn":
    for block in response.content:
        if block.type == "text":
            print(block.text)
```

The `if` line is the habit to learn first. A failed request produces an error, but a successful one always comes with `stop_reason`, the explanation of why Claude stopped generating. From that value we decide to keep the output as it stands, continue the conversation, retry, or move to another model. You will see `end_turn` more than any other value; it means Claude completed its response naturally, so the snippet prints each text block.

Two features change how far this snippet can be trusted.

The first is async tools, where we can answer a tool call with `status: "running"` before its result exists. Claude may end its turn while that call is unfinished, and the code above doesn't wait for it. We send the call's result when it is ready. Should the response come back empty while the call is still running, skip the "Please continue" prompt and use the async tool procedure for empty responses.

The second is Resumable Messages, currently in beta, which allows a single turn to stretch across several requests. When a request enables it, the ordinary steps and samples no longer apply to `max_tokens`, `tool_use`, `pause_turn`, `refusal`, and `model_context_window_exceeded`. Those five values follow the Resumable Messages steps.